The MCP Server Evaluation Guide, a reference file of the mcp-builder skill in Anthropic's anthropics/skills repository, states that answers must be clear and unambiguous. An evaluation here is a set of questions that checks whether an LLM can answer by using an MCP server's tools. Under this rule, every question has to be designed so that it has a single, clear answer, and that answer can be derived from using the server's tools.